The fsi-strip-profile skill (investment-banking plugin, Anthropic's anthropics/financial-services repository) gives an ordered set of fixes for a company profile slide that shows any overlap or cutoff. First, reduce the font size by 1-2pt. Second, shorten the text by abbreviating or removing less critical information. Third, adjust element positions or container sizes. Claude then re-renders the slide, verifies it again, and does not proceed until all text fits cleanly.